Utilization and enrollment data reach the fraud-detection skill in Anthropic's anthropics/healthcare repository on three schedules, all through the data.cms.gov catalog. Annual releases cover Part B utilization benchmarks, DMEPOS utilization and Part D prescribing; these go to detectors D7 (`partb_by_provider*`, `psps`, `partb_by_geography`), D15 and D16 (`partd_by_provider`) respectively. A semiannual release measures provider density versus beneficiaries and becomes `market_saturation_county` for D17. Monthly releases of PECOS enrollment and the specialty map become `ffs_enrollment` and `taxonomy_crosswalk`, which also serve D7.